**Q: My understanding is that non-lawyers running the ip-legal `clearance` skill only get the short attorney brief, and the detailed memo is held back. Correct?**

A: No. The `clearance` skill, the first-pass trademark triage in the ip-legal plugin of Anthropic's claude-for-legal repository, has a non-lawyer gate that applies when the user's Role is Non-lawyer, but the gate does not remove any analysis. Its instruction to Claude reads: "Deliver the full triage memo alongside the brief. Do not withhold the analysis." A non-lawyer therefore receives both documents, the complete triage memo and the 1-page brief to bring to an attorney. They arrive with a warning that the output is a research triage, not legal advice, and that a registered trademark attorney needs to evaluate first.